Once an advisor has confirmed which custodian accounts belong, that selection is meant to stay as the advisor gave it. A matching owner's name is no ground for adding an account, and a different-looking title is no ground for removing one. If the advisor named one account, the scope must not grow to the whole household, and a household must not shrink to a single account. Claude is given these limits in `partials/rules/account-only-systems.md`, part of Anthropic's Claude for Financial Advisors plugin.